Configuration flags control which systems a Claude for commerce agent is set up to use. When you flip a flag to switch off a system that you don't have, two things leave the agent: that system's tools and its prompt lines. Setting these flags is one step in adapting the open-source blueprint by hand, together with implementing the shopping or merchant backend interface and setting your brand name, assistant name, and voice.